**Q: A few decisions in our Claude Enterprise rollout plan are still open. I've put a person's name next to each one. Good enough for kickoff?**

Not yet, because an owner's name alone is not a plan. For each decision that is still open, write down three things:

- What is blocking it
- What it takes to unblock it
- A decide-by date

Suppose your group mapping is unsettled. Next to the owner's name, the entry should state the reason it is stuck, the action or input that would clear it, and the date by which the call gets made. An open item with none of these three is where a rollout stalls, so fill them in before you bring the plan to your stakeholders.